A student is building a homework helper for a course project and copies a Claude agent setup from a teammate. The setup keeps web searches on encyclopedia sites, and it includes a dated string, `managed-agents-2026-04-01`. He considers deleting it as clutter.

That string is a beta header. On Claude Platform, beta headers open up experimental features and new model capabilities before they become part of the standard API. This one belongs to Managed Agents, which is in Beta on the Claude API, Claude Platform on AWS, and Claude Models on Google Cloud (Anthropic managed).

The homework helper uses web domain restrictions through Managed Agents, with `allowed_domains` set on the agent toolset's `web_search` entry. That usage requires the header, so he keeps it. Setting the same field on a tool in a Messages API request requires no beta header for this feature.